Separating Claude Code traffic from an organization's other Claude API workloads takes no manual workspace setup. The first sign-in to Claude Code with a Claude Console account prompts Anthropic to create a dedicated workspace and place that person in it, and later members are enrolled as they sign in. The workspace that results is named Claude Code.